A dream, the asynchronous Claude Managed Agents job that reads a memory store and past session transcripts and writes a new, reorganized store, falls outside zero data retention (ZDR). The feature is in research preview on the Claude API and is not eligible for ZDR, so a workload that requires ZDR cannot run dreams. A single exception exists: self-hosted Managed Agents under Legacy ZDR. The sessions that feed a dream are stateful resources whose transcripts persist until the developer deletes them.